Boat owners at a marina rarely phrase questions the way the help articles are titled. Someone types "how do I charge my batteries at the dock", while the article is called "Connect to shore power". The developer has started a hand-made list of keywords to route questions.

Retrieval is worth trying here: the articles go into Claude's prompt as a fixed information set, with the instruction "When helping users, always check the knowledge base first." Anthropic's IT support example shows this kind of matching. Claude wrote its own test questions, and neither quoted an entry's title. "Hey, I can't log into my email. I think I forgot my password." went to the entry "Reset Active Directory password". "I'm working from home today. How do I access internal resources?" went to "Connect to VPN". Both answers kept the entry's numbered steps in their original order.